**Fable, Mythos, Opus, Sonnet, Haiku: we test across all of them. Does Claude's OpenTelemetry tracing handle each family?**

All five are represented, and the feature's status is stable. The supported models are:

- **Fable:** `claude-fable-5-2`, `claude-fable-5-1`, `claude-fable-5`
- **Mythos:** `claude-mythos-5-2`, `claude-mythos-5-1`, `claude-mythos-5`, `claude-mythos-preview`
- **Opus:** `claude-opus-5-6`, `claude-opus-5-5`, `claude-opus-5`, `claude-opus-4-8`, `claude-opus-4-7`, `claude-opus-4-6`, `claude-opus-4-5-20251101`
- **Sonnet:** `claude-sonnet-5-6`, `claude-sonnet-5-5`, `claude-sonnet-5`, `claude-sonnet-4-6`
- **Haiku:** `claude-haiku-5-5`, `claude-haiku-4-5-20251001`

That makes 20 model IDs. Match the exact ID you call against this list instead of going by family name alone. Platform support is a separate question: API tracing is supported on the Claude API, Claude Platform on AWS, and Claude Models on Google Cloud (Anthropic managed).